Claude Enterprise, as Anthropic announced it on September 10, 2024, offered four main things. The first was an expanded 500K context window, meaning room for more material in Claude's working context. The second was more usage capacity. The third was a native GitHub integration for working on entire codebases with Claude. The fourth was a set of enterprise-grade security features, among them single sign-on (SSO), role-based permissions and admin tooling, which Anthropic said help protect an organization's data and team.